**Q: Vendor sent AI clauses in a SaaS contract. Which claude-for-legal command checks them?**

Use the vendor review command in the ai-governance-legal plugin, part of the anthropics/claude-for-legal repository:

```
/ai-governance-legal:vendor-ai-review
```

It reviews vendor AI terms, such as the AI provisions in a SaaS agreement, against your team's own positions on training on data, liability and model changes. Vendor positions of that kind are recorded in the practice profile, the configuration file that the plugin's cold-start interview writes during setup. As with everything the plugin produces, the result is a draft for attorney review and not a legal conclusion.